After merging two help desks, a furniture maker has a leftover warranty assistant that nobody uses, and the developer has marked it only by adding "OLD" to a comment in the code. Claude Managed Agents offers archiving for an agent, the persistent object that stores a model, system prompt and tools. With the Ruby SDK, the operation is one call that takes the agent's ID:

```ruby
archived = client.beta.agents.archive(agent.id)
puts "Archived at: #{archived.archived_at.iso8601}"
```

No version number is passed here, unlike `client.beta.agents.update`, which takes both the ID and a `version`. The object that comes back has an `archived_at` timestamp, and calling `.iso8601` on it produces a string that the developer can paste into the migration notes or write to a log as the record of when the warranty agent was archived.